The Risk Assessment and Assumption Analysis skill in Anthropic's Bio-Research plugin gives Claude six questions to ask while listing a project's assumptions. What must be true about the biology for this to work? What must the technology be able to do? What assumptions are built into the experimental design? Can the analysis deliver what's needed? If everything works, can the findings be validated? Will the findings be interpretable and meaningful?